`user_profile_not_found` is an error code that the Claude API endpoint `POST /v1/organizations/external_keys` returns with HTTP status 400, in `error.details.error_code` of the response body. It means the request depends on a user profile (the record representing one of your customers) that does not exist in the organization or is no longer active. The request may name that profile by ID, or name a resource bound to it, such as an External Key.